**I made a vault and put my token in it. How does my Managed Agents session get to use it?**

Attach the vault to the session with the `vault_ids` parameter. In Claude Managed Agents (beta), a vault is the container for credentials that Anthropic manages for you, and `vault_ids` is the link between that container and a session.

Notice that the parameter refers to vaults. Your token is a credential, an individual secret stored inside the vault, so the value to supply is the ID of the vault that holds it. If you have lost track of that ID, `GET /v1/vaults` lists your vaults, and `GET /v1/vaults/{vault_id}/credentials` shows which credentials a given vault contains.